The puzzle descriptions in an escape room hint generator have been identical for months. Its owner marks only the last block of each Claude Messages API request, the players' current question, expecting the platform to notice the fixed text before it.

Claude prompt caching does not detect stable content. Its lookback, the backward check from a `cache_control` breakpoint, searches for entries that earlier requests wrote, and writes happen only at breakpoints. The puzzle blocks may match word for word across thousands of calls, yet they give no cache hit unless some earlier request placed a breakpoint at one of those positions.

The owner should move `"cache_control": { "type": "ephemeral" }` onto the final puzzle description block. The first request then writes an entry for the prefix ending there, and following requests with the same puzzle text read it, whatever the players ask.